`access_type` is a user profile field on Claude Platform. When a vendor's customers ("end customers") apply to Anthropic for zero data retention (ZDR), the vendor creates one profile per end customer with `access_type` set to `application`, the default. It then attributes each request for that customer with the profile's ID. The name is `accessType` in Java and PHP, `AccessType` in C# and Go, and `--access-type` in the CLI.

```json
{
  "access_type": "application"
}
```